`include_hook_events` is an option on `ClaudeAgentOptions` that arrived in version 0.1.74 of the Claude Agent SDK for Python, matching `includeHookEvents` in the TypeScript SDK. With the option set, the CLI that the SDK runs emits hook events such as PreToolUse, PostToolUse and Stop, and the message stream yields them as `HookEventMessage` objects.

```python
options = ClaudeAgentOptions(include_hook_events=True)
```